**Q: Surely the top-level `cache_control` argument needs an index or pointer telling Claude which block I mean? I can't find where to specify it.**

No pointer exists because you don't make that selection. When a Claude API request sets `cache_control={"type": "ephemeral"}` at the top level, prompt caching runs in automatic mode and picks the last cacheable block in the request. Nothing inside `system` or `messages` needs a marker:

```python
response = client.messages.create(
    model="claude-opus-5-6",
    max_tokens=16000,
    cache_control={"type": "ephemeral"},  # last cacheable block is chosen
    system="You are an expert on this large document...",
    messages=[{"role": "user", "content": "Summarize the key points"}],
)
```

This Python SDK call is the recommended form. If you do need to name a specific block yourself, switch to manual caching by putting `cache_control` inside that content block. In both modes caching is a prefix match, so a byte change in the prefix invalidates what follows.